**Declaring `memory_20250818` in a Messages request**

`{"type": "memory_20250818", "name": "memory"}` turns on the Claude API memory tool, a directory of files that Claude reads and writes across conversations. It goes in the `tools` list and needs nothing more. `name` must be exactly `memory`, and you write no input schema, because Anthropic provides the tool. The tool is available on Claude 4 and later models. A Python SDK request looks like this:

```python
client = anthropic.Anthropic()

message = client.messages.create(
    model="claude-opus-5-6",
    max_tokens=2048,
    messages=[{"role": "user", "content": "Help me respond to this customer service ticket."}],
    tools=[{"type": "memory_20250818", "name": "memory"}],
)
```